A freelance medical writer has been handed notes on how a trial will run, why it was built that way, which dose it uses and when it stops, and she needs an order to put them in. The clinical-trial-protocol skill in Anthropic's anthropics/healthcare repository gives Claude an outline for the Study Design section of a protocol, about 150 lines in four subsections:

- 4.1 Overall Design (50 lines)
- 4.2 Scientific Rationale for Study Design (50 lines)
- 4.3 Justification for Dose (30 lines)
- 4.4 End of Study Definition (20 lines)

Her notes map onto these in turn: 4.1 describes the design, 4.2 explains why it was chosen, 4.3 defends the dose or, for devices, the settings and procedure, and 4.4 defines completion and early termination. The outline sits in the skill's Step 2 file, `02-protocol-foundation.md`.